# Design note: what a 503 from `/readyz` says about the Agent Proxy key

Claude Code's self-hosted Agent Proxy ties its readiness to Anthropic's acceptance. `curl http://127.0.0.1:8081/readyz` answers 200 once Anthropic has accepted a heartbeat from the proxy, and it can go on answering 200 for up to 90 seconds after heartbeats begin failing.

A bad Agent Proxy key therefore shows up as a readiness failure. When the key is wrong, expired, or revoked, Anthropic refuses it and `/readyz` returns 503.

The status code doesn't name the cause. If the proxy's log has heartbeats refused with status 401 or 403 alongside the 503, the tool for finding the cause is `claude self-hosted-agent-proxy doctor`, run on the proxy's machine as the proxy's account. From your own login, it reports failures that are expected there. Its `API:` line decides the next move: a failure carries a message with a matching fix, and a pass means contacting your Anthropic account team.

Three messages on that line identify a key that is wrong, expired, revoked, or not recognized:

- `refused the agent proxy key`
- `this key doesn't match our records`
- `refused to trade the agent proxy key`, when the stated reason is a revoked key or token or an unrecognized key

The third message counts as a key problem only with one of those reasons.

For these messages, the remedy has two steps in a fixed order: replace the key, then restart the proxy. One case follows a different path. If the key may have leaked, use the procedure for responding to a leaked Agent Proxy key instead of a routine replacement.